# Worked example: moving a ticket-tagging job to Claude Fable 5.2 in a CMEK organization

A job tags support tickets with Claude Opus 5 through the Messages API on the Claude API. The organization uses customer-managed encryption keys (CMEK). The job forces a call to a tagging tool, uses structured outputs, consults an advisor, and lists explicit fallback models.

| Setting | On `claude-opus-5` | On `claude-fable-5-2` |
|---|---|---|
| `tool_choice` | `tool` | `auto`, plus an instruction |
| `strict: true` on the tool | Set | Removed |
| `output_config.format` | Set | Removed |
| Advisor `model` | `claude-opus-5` | `claude-fable-5-2` |
| `fallbacks` | Explicit list | Permitted targets only |

**Tool choice.** Claude Fable 5.2 rejects the forced values `any` and `tool`. The request now uses `auto`, and the prompt tells the model explicitly to call the tagging tool.

**Validation.** The usual replacement adds `strict: true` tools or JSON outputs. Under CMEK, Claude Fable 5.2 offers neither form of structured outputs, although Claude Opus 5 does. Both settings come out, and the job's own code validates the tool input and the output.

**Advisor.** In the advisor tool (beta), the executor is the model that does the task. Claude Opus 5 as executor accepted advisors such as Claude Opus 5 and Claude Fable 5.1. Leaving `claude-opus-5` as advisor to a Claude Fable 5.2 executor would return a 400 error, so the advisor changes too. The only other valid choice is `claude-mythos-5-2`.

**Refusals.** The `fallbacks` parameter (beta, header `server-side-fallback-2026-07-01`) re-runs declined requests on another model. The list is trimmed to Claude Fable 5.2's permitted targets, and the handler is extended to every `stop_details.category` value.